# Briefing: When Claude's Building Blocks Load and How Long They Last

**Basis:** the comparison table in Anthropic's "Skills explained" guide, March 5, 2026.

**Prompts.** These natural-language instructions given during a chat load on each turn. Their persistence ends with the single conversation in which they were written.

**Projects.** A Project is a self-contained workspace with its own chat histories and knowledge base. Its content is always loaded inside the project and persists within that project.

**Skills.** Folders of instructions, scripts and resources, Skills carry across conversations. They load dynamically, as needed.

**Subagents.** A subagent is a specialized assistant that handles a discrete task and returns results to the main agent. It persists across sessions and loads when invoked.

**MCP.** The Model Context Protocol links Claude to external systems. The guide lists it as always available and describes its persistence as a continuous connection.

## What a continuous connection looks like

The guide illustrates MCP with a company's Google Drive. After the Drive is connected, Claude is able to search its documents, read its files and draw on internal knowledge with no manual uploads, and the link stays in place and updates automatically.

## Patterns across the five

Skills and subagents both outlast a single exchange and both wait until they are called for, the former loading as needed and the latter when invoked. Projects and MCP are the two described with the word "always": "Always in project" and "Always available".